**A user uploaded several scanned images and two PDFs, then asked Claude to fetch a modest PDF report. It errored. The report itself isn't big, so why?**

If the `web_fetch_tool_result` shows the error code `content_too_large`, the likely cause is the total. Claude's web fetch tool returns that code when a fetched PDF would take the request past the PDF page or size limits, and the PDFs and images already in the conversation count toward those limits. A small report can be the file that crosses the line.

Remove earlier PDFs or images that are no longer needed and try again; the fetch can then succeed. Lowering `max_content_tokens` won't help, since that parameter applies to text and not to binary content like PDFs.